**When the gateway tags system messages in place of user text**

Sometimes the `user` messages that follow Claude's most recent reply contain nothing the Claude apps gateway can tag for an Amazon Bedrock guardrail. A tool call by Claude is treated as a reply for this purpose. In that situation, the tags go on the mid-conversation system messages that came after the reply. This substitution is part of the `last_message` value of `input_tagging`, a `guardrail` key that gateway servers support from Claude Code v2.1.316.